**Q: SLG policy scopes in Zoom Phone, please. Also, why do I see two update endpoints?**

SLG stands for shared line group. The granular scopes reference in the Zoom plugin for Claude (anthropics/knowledge-work-plugins) lists these OAuth scopes, each with an `:admin` or `:master` suffix:

- Add a policy setting to a group: `phone:write:shared_line_group_policy`
- Get a group's policy: `phone:read:shared_line_group_policy`
- Update: `phone:update:shared_line_group_policy`
- Delete an SLG policy setting: `phone:delete:shared_line_group_policy`

The two update endpoints are "Update a shared line group policy" and "Update an SLG policy setting". They are distinct entries in the reference, but both map to the same scope, for example `phone:update:shared_line_group_policy:admin`.